**My engineering director wants a daily report on how our teams use Claude Code, with spend included. I'd really like to avoid assembling it by hand every morning. Is there something I can call from a script?**

Use the Claude Code Analytics API, which Anthropic launched on September 10, 2025. It gives an organization programmatic access to usage metrics for Claude Code, aggregated by day. The data includes productivity metrics, tool usage statistics, and cost data, so the spend figures your director wants come from the same API as the activity figures. Since the aggregation is daily, the numbers match the rhythm of a once-a-day report.